Signing in with Claude rests on two OpenID specifications: OpenID Connect Core 1.0 for the sign-in flow and the ID token, and OpenID Connect Discovery 1.0 for the discovery document. Two exceptions are known. ID tokens are signed with ES256 by default, where OpenID Connect defaults to RS256, and an app has no means of requiring a new sign-in. Pushed authorization requests (PAR, RFC 9126) are available but optional. The feature is a Beta Service, so its endpoints, parameters and behavior can change.